**Finance asked why I'd choose `"global"` over `"eu"` for Claude Haiku 4.5 on Google Cloud. Is there a price or billing angle I can give them?**

There is a price difference. On Claude Models on Google Cloud (Google managed), multi-region endpoints such as `"eu"` and regional endpoints both cost 10 percent more than the global endpoint for Claude 4.5 and later models, which includes Claude Haiku 4.5. In the regional case, the premium reflects infrastructure costs for dedicated regional capacity.

Pay-as-you-go doesn't constrain the choice, since global, multi-region and regional endpoints all accept that traffic. Provisioned throughput needs a separate check. Open the model's page from Google Cloud's "Anthropic's Claude on Google Cloud models" documentation to see which endpoint types offer it for that model.